The word "async" in async tools, a Claude Messages API feature, refers to when a tool's result is sent in the conversation: a `tool_result` with `status: "running"` goes first, and the outcome follows in a later message. It has nothing to do with async functions in an application's code. Python's `@beta_async_tool` and `AsyncAnthropic` belong to that other category, and the async tools feature is unrelated to both of them.